**Annotated configuration: an mTLS host under TLS termination in Anthropic Sandbox Runtime (srt)**

With the experimental `network.tlsTerminate` setting, srt's proxy decrypts HTTPS traffic in-process. An upstream that uses mutual TLS (mTLS) breaks under that arrangement: only the client inside the sandbox holds the client certificate, so the proxy cannot re-originate the connection for it. This configuration handles such a host:

```json
{
  "network": {
    "allowedDomains": ["*.example.com", "internal-mtls.example.net"],
    "deniedDomains": [],
    "tlsTerminate": {
      "excludeDomains": ["internal-mtls.example.net"],
      "extraCaCertPaths": ["/etc/internal-mtls-roots.pem"]
    }
  }
}
```

**`excludeDomains`** takes patterns in the `allowedDomains` syntax. Matching CONNECTs are tunnelled opaquely, and the client completes its own handshake with the real upstream. The host remains subject to the domain allowlist, which is why it appears in both lists. Neither `filterRequest` nor credential injection applies to its HTTPS traffic. The other intended use is certificate-pinning clients, which reject the proxy's MITM certificate.

**The omitted CA paths.** No `caCertPath` or `caKeyPath` is given, so srt uses an ephemeral MITM CA. The sandboxed process gets a trust bundle of that CA plus the host's regular roots, and both proxy-minted and real upstream certificates verify against it.

**`extraCaCertPaths`** appends PEM CA files to the bundle, after the MITM CA and the host roots. A site-local root such as an internal mTLS CA has to be there, because the trust variables srt sets (`SSL_CERT_FILE`, `GIT_SSL_CAINFO`, ...) replace each tool's own trust configuration; without it the excluded host can never be verified. Only `CERTIFICATE` blocks are copied, so a private key in a combined PEM is never exposed to the sandbox. Files that are missing, unreadable or contain no certificate block are skipped, which makes it safe to list paths present on only some hosts.